**Q: What coding habits keep a Zoom Meeting SDK Linux bot from breaking across SDK versions?**

Four items on the resilient bot checklist in the partner-built Zoom plugin's Meeting SDK Linux guide (anthropics/knowledge-work-plugins) address this:

- Always check capabilities before calling methods, for example `CanStartRawRecording()` before `StartRawRecording()`.
- Use heap memory mode for raw data.
- Detect the SDK version at compile time or runtime.
- Test against the actual SDK headers rather than documentation examples.

For audio, the guide sets heap memory mode during initialization:

```cpp
InitParam init_params;
init_params.rawdataOpts.audioRawDataMemoryMode = ZoomSDKRawDataMemoryModeHeap;
```